**I assumed turning thinking on means every reply has a thinking block, so my prefix check test just sends "hi" three times. Why does it never find anything?**

That assumption doesn't hold for adaptive thinking. With `"type": "adaptive"` on a model such as `claude-opus-5-6`, Claude can skip thinking on an easy prompt, and it can skip it on any given turn. The Claude API's prefix check validates thinking blocks against the content before them, so a session without blocks proves nothing.

Use prompts that make Claude think, like "How many positive integers below 500 have exactly 6 positive divisors?", and have the test verify that the first response contains a `thinking` block. Expect variation as well: a skipped turn lowers the number of thinking blocks and of `input_transformations` entries (returned under the beta header `thinking-binding-controls-2026-08-01`).